**Questions and answers: keeping the Anthropic SDK for Python in step with API changes**

The answers below follow CLAUDE.md, the contributor guide of the anthropic-sdk-python repository.

*What notices when a spec change leaves hand-written code behind?*
Tripwire tests do. They compare a hand-written list with the generated type it came from. The guide lists `test_binary_media_types_track_generated_api_types`, plus stable and beta versions of both `test_message_delta_fields_are_all_accumulated` and `test_tracks_tool_input_type_alias_is_up_to_date`.

*Are those tests meant to last?*
No. The guide calls them a stopgap. The aim is a generator that emits whatever depends on generated output, so that a change to the spec updates it directly. A tripwire is removed once the code it guards is produced by the generator. Before that point, contributors still write them.

*What proves that a behaviour change works?*
A test that failed before the change and passes afterwards, with the negative branch included so that a wrong implementation fails. Coverage extends to both the sync and async clients and both the beta and stable modules.

*Which documents need attention when the API changes?*
Docstrings, `helpers.md` and `tools.md` must all stay accurate. Public docs address users, so they refer to the package as "Anthropic SDK for Python" and leave out internal layout.

*Can the change be described in `README.md`?*
The guide says not to add documentation there. It also excludes links to individual docs pages and to the repository's own Markdown guides, leaving the link to the docs site as the only documentation link. The home for documentation is platform.claude.com/docs.